Dash, the macOS API documentation browser, supports 200+ docsets (its documentation sets), according to the Dash plugin listing in the Claude marketplace. The listing names Swift, Python, JavaScript, TypeScript, React, Node.js, Ruby, Go, Rust, Java, C++, Django, Ruby on Rails, PostgreSQL and Docker, and adds that there are many more beyond those.